A university lab manager, Diego, brings in a fresh group of research assistants each term and asks them to join the lab's organization one at a time. He would like a Python script to handle that, to show what has gone out and to deal with the occasional mistake.

Organization invites in the Anthropic Python SDK fit the job, through the beta resource `client.beta.organization.invites`:

```python
invites = client.beta.organization.invites
invite = invites.create(**params)
invite = invites.retrieve(invite_id)
page = invites.list(**params)
invites.delete(invite_id)
```

`create` is POST /v1/organizations/invites and `retrieve` is GET /v1/organizations/invites/{invite_id}; both return `BetaOrganizationInvite`. `list` is GET /v1/organizations/invites and returns `SyncPage[BetaOrganizationInvite]`. `delete` is DELETE /v1/organizations/invites/{invite_id} and returns `InviteDeleteResponse`. The resource has no update method, so Diego's script cannot edit an invite in place and works with these four calls.